Rocket's engineers improved the look of their generated websites through experimentation with Claude Sonnet 4.5. They ran hundreds of experiments, adjusting system prompts, context layers and research inputs to get high-quality visual output from the model. Anthropic's case study of the company reports that within weeks Rocket was generating creative, animated and media-rich website designs with zero iterations required.